`onReceiveTranscriptionMsg` is the transcription event of Client View, the full-page integration of the Zoom Meeting SDK for Web. It passes transcription messages to a callback registered with `ZoomMtg.inMeetingServiceListener()`. The event has a precondition, noted in the Zoom plugin's `zoom-meeting-sdk-web` skill: the "save closed captions" setting must be enabled.

```javascript
ZoomMtg.inMeetingServiceListener('onReceiveTranscriptionMsg', (data) => {
  console.log('Transcription:', data);
});
```